Priya runs support operations at a regional insurer. Her team's ticket-sorting prompt gives Claude only the category definitions, and roughly three tickets in ten land in the wrong queue. She needs to know which improvements deserve engineering time.

The Claude Cookbook guide "Classification with Claude" (published May 19, 2024) measures this for insurance tickets in 10 categories, using a Python notebook that sets the model to `claude-haiku-5-5`. On a 68-ticket test set it reported:

- Random baseline: about 10% accuracy
- Simple prompt: about 70%
- RAG (retrieval-augmented generation, which here adds the 5 most similar labeled tickets to the prompt as examples): 94%
- RAG plus chain-of-thought, where Claude reasons before giving the label: 97%

Priya's prompt resembles the simple stage. Retrieved examples produced the larger jump beyond it, so her team should add those first and then the reasoning step.